**When the person setting up reviews doesn't own the GitHub organization**

Suppose a Claude Ship admin plans to enable Claude Code's Code Review but isn't an Owner of the company's GitHub organization. One part of the job belongs to someone else, and it should be finished first. The admin asks the GitHub organization's Owner to handle it ahead of setup, because two tasks require that role: installing the Claude GitHub App and linking the app to the Claude organization.